An engineering lead writes the same kind of update to her manager every week and wants Claude to keep the pattern for good. She expects a long setup conversation.

A Claude Skill, a saved procedure that Claude loads when a task matches, can be described to Claude in one message that names the format, sets the tone and includes an example:

```
Create a skill for my weekly team update. The format: three sections, wins, blockers, and priorities, each with at most three bullets. The tone: direct and factual, written for my manager to skim. Here's an example of an update that worked well: [paste one you were happy with].
```

She replaces the bracket with a real update, and anyone with another task swaps in their own details. Claude builds the skill file. Skills need Code execution and file creation on, and are offered on Free, Pro, Max, Ultra, Team and Enterprise plans.